The Sentry MCP server, once integrated with Claude Code, gives a developer access to errors and issues from Sentry. An MCP server exposes a service's tools and resources so that Claude Code can use them. With the Sentry issues available as context, the developer can debug without leaving the terminal. Anthropic offered this integration as an example when it announced remote MCP support in Claude Code on June 18, 2025.